A chess-coaching company measures how long each conversation turn is, with reporting jobs in TypeScript, C#, and Java. All three assume that every message has a body, so a message with nothing in it would break them.

That assumption no longer holds for beta messages in the Claude SDKs for API version `2026-10-21`. There, `BetaMessageParam` is a union of user, assistant, and system types, and content is optional on the system type, `BetaSystemMessageParam`. Each language signals the gap differently:

- TypeScript (`@anthropic-ai/sdk` v1): the `content` of a `BetaMessageParam` can be `undefined`.
- C# (`Anthropic` v13): `BetaMessageParam.Content` can be `null`.
- Java (v3): in beta, `content()` returns an `Optional<BetaMessageContentParam>`.

Each job should check for the missing value before it measures anything. Java code on the non-beta `MessageParam` needs no such check, because its `content()` returns a plain `MessageContentParam`.